**From a plain prompt to running Skill code**

"Create a presentation about renewable energy with 5 slides" never mentions a Skill by name. Sent through the Claude Messages API to `claude-opus-5-6`, with the PowerPoint Agent Skill in `container.skills` and the code execution tool enabled, that prompt still leads to the right Skill. Claude recognizes on its own that the task calls for it, reads the Skill's complete instructions, and executes the Skill's code to build the deck. The stage where complete instructions are loaded, after discovery through metadata alone, is called the second level of progressive disclosure.